**Q: Does Azure-hosted Foundry have any exclusive models for on-demand compaction? We may move off it to Google Cloud someday, and I'd hate to get stranded.**

It has none. On-demand compaction is the Messages API beta in which your application asks Claude for a summary that replaces earlier messages. Microsoft Foundry (hosted on Azure) lists seven models for it: Claude Opus 5.5, Claude Opus 5, Claude Opus 4.8, Claude Sonnet 5.6, Claude Sonnet 5.5, Claude Sonnet 5 and Claude Haiku 5.5. All seven also appear on Microsoft Foundry (hosted on Anthropic), Claude Models on Google Cloud (Anthropic managed) and Claude Models on Google Cloud (Google managed), which share a list of 17. Moving away from Azure hosting keeps your model listed. The reverse move can fail, since ten of the 17 aren't listed on Azure hosting.